**Q: I wrote deny rules in my Claude Code settings. In auto mode, does Claude know about them ahead of time, or does it only find out when it hits one?**

Claude sees them. Claude Code 2.1.353 (December 18, 2026) changed auto mode to show Claude the block rules from your settings, so that it runs into them less often. Three kinds of block rule are shown:

- `permissions.deny`
- `autoMode.soft_deny`
- `autoMode.hard_deny`

The change was made on every provider, so it doesn't depend on where your model is served from. The stated effect is "less often", not "never": Claude can still attempt something that one of your rules blocks.